**Counting graduates without relying on the date**

A tally of members who finished a Claude Academy course goes wrong if it counts completion dates, because a finished enrollment can have `status.completed_at` set to `null` when the date is unknown. On any other status the field doesn't exist. It also goes wrong if it counts everything outside a list of known unfinished statuses, since Anthropic can introduce new ones and those are to be treated as not completed. The reliable test on Admin API enrollment data is whether `status.type` equals `completed`, a final status.